Three video exports are rendering at once in a marketing studio's assistant when the user says, "Stop the vertical one." The app has a `cancel_render` tool that takes a job ID, but its placeholder replies only ever said "Started."

The assistant uses async tools on the Claude Messages API with `claude-opus-5-6`: each slow call gets a `tool_result` with `status: "running"`, and the output follows in late results. A running result's `content` should say that the work is still running and include whatever identifies it. The model needs that ID if another tool, such as `cancel_render`, accepts one.

```json
{
  "type": "tool_result",
  "tool_use_id": "toolu_01",
  "status": "running",
  "content": "Render job r-204 (vertical) is still running."
}
```

With several calls in progress, repeating `r-204` in each late result can help `claude-opus-5-6` tell which call the output belongs to. The wait tool (`wait_20261101`) must be in `tools`.